Five jobs around Zoom AI Companion each call for particular skills. To stream a transcript live, use `rtms`. For a summary once the meeting is over, use `zoom-rest-api`; a deterministic backend pipeline for transcripts adds `zoom-webhooks` to it. Controlling AI features in an embedded meeting falls to `zoom-meeting-sdk`, and an AI agent that searches Zoom meeting context and invokes tools uses `zoom-mcp`. The mapping comes from the AI Companion Integration guide in the Zoom plugin for Claude.